Every 403 in a nonprofit's project-tidying bot is logged as "missing permission", yet the bot's key already holds `delete:compliance_user_data`. The failures come from two calls to Claude's Compliance API:

```text
DELETE /v1/compliance/apps/projects/{project_id}
DELETE /v1/compliance/apps/chats/files/{claude_file_id}
```

For a project in the new projects experience, or one of that project's files, an organization's compliance settings can refuse the delete regardless of the key's scopes. The response is a 403 `permission_error`, the same status and type as a scope error, and it usually carries a code in `error.details.error_code`.

The bot should branch on that code, because the project delete and the file delete word their messages differently. `organization_requires_own_api_key` means resend with a Compliance Access Key that covers only the project's organization. `organization_compliance_restricted` means do not retry.